**We ship a product built on Claude in Microsoft Foundry, and our customers use Claude through it. I was about to link our Azure subscription in Anthropic's Verification Portal. Anything to know first?**

Hold off, because your case is the exception. When your own customers use Claude through your product on Claude in Microsoft Foundry, you don't link the Azure subscription yourself. Your Anthropic account team links your Foundry organization instead, so contact them.

Outside that case, linking an Azure subscription to an Anthropic organization covers a single platform, Claude in Microsoft Foundry. The link proves that you administer the subscription so that programs you're approved for can apply there, provided that the platform offers them. Getting it right the first time matters, since only Anthropic can unlink an account or move it to another organization.